People at a film production company type a budget code into the name of each Claude Enterprise project, and the spellings drift until the finance script can no longer match them.

Project tags offer a structured alternative: each tag has a list of values, and tags are set on projects. The Admin API for project tags is in beta. On an Enterprise Admin API key, `read:project_tags` reads the organization's tags, the value list of each tag, and the tags that each project carries. `write:project_tags` adds values to a tag's list, such as a new production's code, and sets or removes tags on a project.

Both scopes reach projects throughout the organization, and that includes private projects. The Claude Help Center article "Track spend by cost code with project tags" says which organizations can use the feature.